**Is Claude's thinking simply uncacheable?**

*A colleague told me prompt caching skips thinking entirely, because marking a thinking block throws an error. Our agent transcripts are long, so I'd like a second opinion.*

Your colleague saw a real error but drew the wrong conclusion. A cache breakpoint, set with `cache_control`, isn't allowed on the thinking block itself, and the Claude API returns a 400 `invalid_request_error` for it:

```text
messages.{i}.content.{j}.thinking.cache_control: Extra inputs are not permitted
```

Thinking can still be cached. Put `cache_control` on a block that comes later, and the thinking before that block is cached with it. Also keep `thinking.type` and the top-level effort the same throughout the conversation, since changing either can make cached content stop matching.